**Q: Layering lots of narrow interest filters should get me cheaper, better-matched leads. Will the ad-manager skill help me build that?**

Its guidance points the other way. The Change Playbook of the ad-manager skill in Anthropic's small-business plugin lists stacking narrow interest filters as not worth doing. It gives two reasons: small audiences cost more per result, and the ad platform's own targeting usually beats hand-built layers. The targeting changes it does consider worthwhile are different in kind: narrowing geography to the area the owner actually services, excluding existing customers from acquisition campaigns, and widening an exhausted audience when frequency is above 4.